**What can an MCP client say about itself in its capabilities object? Is there a fixed list?**

In the Model Context Protocol (MCP) schema version 2026-07-28, the `ClientCapabilities` interface describes what a client may support. It has five fields, and every one of them is optional: `experimental`, `roots`, `sampling`, `elicitation` and `extensions`. Two of them, `roots` and `sampling`, are deprecated as of 2026-07-28 (SEP-2577), though they stay in the specification for at least twelve months.

The list isn't fixed. Those five are the known capabilities that the schema defines, but the set is open, and any client can define additional capabilities of its own. A server reading a client's capabilities may therefore come across entries beyond the five named fields.